**Dashboard question: since moving ticket routing to Claude, we solve 72 percent of tickets in the first interaction and send 25 percent up to a higher tier. Good or bad?**

One number is typical and the other misses the target.

The 72 percent is your first-contact resolution rate, the share of tickets resolved during the first interaction with the customer. Industry benchmarks typically range from 70 to 75 percent, and top performers reach 80 percent or higher.

The 25 percent is your escalation rate, which measures how often tickets go to higher support tiers. Strive for below 20 percent; best-in-class systems achieve 10 percent or less. Lower escalation rates often indicate more accurate initial routing.